To connect a source of feedback from users, the design plugin in Anthropic's knowledge-work-plugins repository includes the Intercom MCP server, a connector between Intercom and the plugin. Four alternatives are named alongside it as options that are not included servers: Productboard, Canny, UserVoice and Dovetail. The plugin groups these five products in its user feedback connector category, and its files point to whichever one is connected with `~~user feedback`.